**A domain-based name does not pin the URL in the MCP Registry**

While reviewing a colleague's integration, Priya notices a Model Context Protocol (MCP) server named `com.example/weather` whose endpoint is on a completely different domain. She suspects a bug, since she expected such a mismatch to be rejected at publishing.

The MCP Registry, which is in preview, makes no such comparison. With DNS authentication or HTTP authentication, two of the methods a publisher can use to prove control of a namespace, the name `com.example/weather` proves control of `example.com`. The Registry does not check that the remote URL, the `url` in the `remotes` entry of `server.json`, is on `example.com`.

Priya reads the two fields separately. The name tells her that the publisher controls `example.com`. Whether the endpoint is on that domain is something she sees only by looking at the URL herself.